**Q: Before I show this to our GC: as I understand it, the employment-legal expansion skill won't pick between an EOR and a local entity for us, and won't write the employment contract either. Have I got that right?**

Correct on both counts. The international-expansion skill, in the employment-legal plugin of Anthropic's claude-for-legal repository, lists both among the things it does not do.

On the EOR (employer of record) vs. entity choice, it "frames it for the right decision-makers". That framing appears in its output plan as a table, a permanent establishment risk flag if applicable, and questions for the CFO and tax. The tracker's `eor_or_entity` field can be set to `undecided`.

As for the local employment agreement, the skill flags that outside counsel must draft it. Reviewing or drafting that agreement is one of the tasks the skill assigns to outside counsel in Step 3.